**What's the full set of calls for managing our organization's plugins in Python? I want to add, look up, change and remove them.**

All four tasks, plus listing, are on `client.organization.plugins` in the Anthropic Python SDK. Two methods use the collection path /v1/organizations/plugins: `create(**params)` sends a POST and returns a `Plugin`, and `list(**params)` sends a GET and returns `SyncPageCursor[Plugin]`, a cursor-paginated list. The other three act on /v1/organizations/plugins/{plugin_id}. `retrieve(plugin_id, **params)` is a GET and `update(plugin_id, **params)` is a POST, each returning a `Plugin`. `delete(plugin_id)` is a DELETE and returns a `DeletedPlugin`.

```python
plugins = client.organization.plugins.list()
plugin = client.organization.plugins.retrieve(plugin_id)
deleted = client.organization.plugins.delete(plugin_id)
```